Marta runs strategy for a mid-sized packaging manufacturer, and her board wants a view on a new market by the end of the month. She already drafts her analysis with Claude, and she wants to hear from people who know the field without stepping away from that work to hunt for them.

The Claude marketplace lists a plugin called Guidepoint that is aimed at this need. A plugin is an addition that a user connects to Claude, and the Guidepoint page offers an "Add to Claude" link for doing so. Its tagline reads "Real-time access to trusted expert knowledge," and its stated purpose is to embed trusted expert insights directly into research and decision-making workflows in real time. For Marta, that means expert material arrives inside the research she is already doing with Claude.